A bicycle shop's repair assistant, built on Claude, has a tool for looking up part compatibility. The developer inherited an eval script that prints a single percentage, and he plans to start rewriting the tool's description tonight to push that number up.

Eval hill-climbing, the cycle of changing the app and re-scoring it on a fixed eval, requires two proofs before round one. First, he shows that the mechanism being tuned is wired in: the description he edits has to be the one the eval run really uses. Second, he recomputes the headline percentage from the raw per-case results and confirms it matches what the script prints.

Skipping these checks risks tuning a disconnected mechanism or chasing a mis-aggregated score. The number might move, but he would be "improving" an artifact of the measurement and shipping nothing to the shop's customers.